A solar panel installer's developer has been told, as part of a fix, to retire a signing authority that the quoting tools no longer seem to need, and wants a checklist before touching anything.

Revoking an unused certificate authority (CA) on a Claude Enterprise MCP tunnel goes in three stages:

1. Print the CA fingerprint of every install of the tunnel and list them.
2. Add the fingerprint of any old CA that a proxy might still serve.
3. Have an Owner compare the list with the CAs under **Certificates** that aren't revoked.

The Owner revokes only a CA that is absent from the list. Two conditions must also hold: no CA replacement is under way, and each install that needs a tool call test passes it on the CA that stays. Revocation breaks requests immediately for installs still using that CA. Research preview tunnels need release 3.0.0 or later.